Claude's Active sessions list, under Settings > Account, shows the device and approximate location of each login. If an entry comes from a location the user doesn't recognize or a device they don't use, the user should terminate that session right away and consider changing their password. Terminating logs the device out of the Claude account but not out of Claude Code.